# Four patterns of subagent use in Claude Code

A subagent in Claude Code is a self-contained Claude instance with its own context window. Anthropic's guide of April 7, 2026 notes that every subagent costs something: it needs a new context, uses tokens and places the developer one step further from the work. Delegation therefore pays off only where isolation, parallelism or a fresh perspective is useful, and the guide's four practical patterns can each be read against those three benefits.

Research before implementing relies on isolation. When a feature is being added to unfamiliar code, a subagent studies that code first, and the main conversation receives a synthesized summary instead of twenty files of raw context. The implementation discussion then begins informed rather than exploratory.

Parallel modifications draw on parallelism. If one pattern must be updated across several files, each subagent takes its own file. The guide states that three subagents working this way complete in roughly the time one would take, and that none is confused by context from the others.

Independent review supplies the fresh perspective. After a complex implementation, a reviewing subagent examines the code with no knowledge of the tradeoffs that were weighed, the approaches that were rejected or the assumptions that were made. From that outside position it surfaces issues the main conversation might miss.

The pipeline workflow applies isolation stage by stage. Subagents are chained with explicit handoffs: the design subagent is not distracted by implementation concerns, the implementation subagent works from a clean spec, and the testing subagent evaluates the result independently.